**Output styles in Claude Code**

Output styles are files in `.claude/output-styles/` that inject instructions into Claude Code's system prompt. They load at the start of every session, are never compacted, and are cached after the first request within a session. Anthropic's June 18, 2026 article "Steering Claude Code" says that, because they sit in the system prompt, output styles carry more instruction-following weight than CLAUDE.md, rules, skills, subagents or hooks, and that they should be used judiciously.